The amount of a session budget in Claude Managed Agents (beta) is given in cents, so "500" means $5. That amount is a cap shared by all threads of the session, not a separate allowance for each thread. Each thread's cost is priced at the model that served it. As the cap is reached, threads pause independently of one another.